**A server-side fallback to Claude Sonnet 5 loses newer reasoning**

A Claude API request that falls back server-side from Claude Sonnet 5.5 to Claude Sonnet 5 returns 200, yet the fallback model works without the `thinking` blocks Claude Sonnet 5.5 wrote earlier, because it cannot read them. Five other models do keep that reasoning: Claude Opus 5.5, Claude Opus 5.6, Claude Sonnet 5.6, Claude Fable 5.2 and Claude Mythos 5.2. A switch to any model beyond those five has the same effect as the fallback, a drop whose reason is `model_binding_mismatch`.